**HR sent me five names to offboard from Claude Enterprise. Four turned up when I searched by email and one came back empty. Did I break something?**

Probably not. A person who was invited but never joined isn't a member yet, so the email lookup returns nothing for them. List the organization's invites, find that person's `pending` invite, and withdraw it.

For the four who were found, take each `id` from the lookup and call `DELETE /v1/organizations/users/{user_id}` on the Admin API. A seat they held, if any, goes back to the pool. Your Enterprise Admin API key needs `read:members` for the lookups and `write:members` for the deletes. Members who hold administrative roles can't be removed through the API.